A gym membership app gives its agent a function that cancels subscriptions. The developer wants cancellations gated by approval, but the existing handler executes every request the moment that it arrives.

That handler has to change first. In Claude Managed Agents (beta), a custom tool is run by the application itself, so an application that ignores the permission outcome can run denied calls or calls still waiting for approval. Before setting a `permission_policy` on the tool, the handler should read `evaluated_permission` on each `agent.custom_tool_use` event:

- `allow`: run the tool and send the result.
- `ask`: approve or deny first, and run only if approved.
- `deny`: skip the call.

Older tool runners and environment workers can run denied calls too, so update to the latest SDK version first. Those in Python SDK 2.16.0, TypeScript SDK 1.16.0, Go SDK 2.17.0 and later handle this logic, though the application still sends the confirmation for `ask`.